Two curators at a film festival both see the prompt to publish a screening slot. One allows it from her laptop, and the other denies it from his phone seconds later. The developer needs to know whose answer counts.

The scheduling assistant runs on Claude Managed Agents (beta) with Anthropic's reference custom tool loop for Python. Each answer is a `user.tool_confirmation` event, and the loop treats the first processed one for a call as the decision, whoever sent it. A confirmation without `processed_at` is only queued, and the server can still drop it, so the loop skips it. If her allow is processed first, it decides the call and ends any approval prompt still open.

"Whoever" includes scripts. One holding an API key, a Claude API access token or a self-hosted worker's cloud credentials can approve its own call, so those credentials must be kept away from scripts.